**Reference card: Claude Message Batches API limits by usage tier**

A Message Batch is made of parts called batch requests, and one batch can hold thousands of them. The Message Batches API has its own rate limits, and all models share them. Ramp limits, which cap how quickly an organization's token usage on a model can grow, don't apply to it.

| Tier | Requests per minute (RPM) | Batch requests in processing queue | Batch requests per batch |
| --- | --- | --- | --- |
| Start | 1,000 | 200,000 | 100,000 |
| Build | 2,000 | 300,000 | 100,000 |
| Scale | 4,000 | 500,000 | 100,000 |

**Reading the columns**

- The RPM figure is a limit on requests to all API endpoints.
- The queue figure counts batch requests, not batches. One batch containing 8,000 requests takes 8,000 places, and each place is held until the model has successfully processed that request.
- The per-batch maximum is 100,000 on all three tiers. An empty queue therefore holds two full-size batches on Start, three on Build, and five on Scale.

**Caveats**

These are the standard limits for each tier and represent maximum allowed usage, not guaranteed minimums. A new organization, or one with limited usage history, may begin in the Evaluation tier with lower limits.

**Beyond Scale**

Contact sales through the Rate limits page in the Claude Console (`platform.claude.com/spending/rate-limits`). On Claude Models on Google Cloud (Anthropic managed) and Claude Platform on AWS, use **Request higher limits** on that page if it appears.